# Decision guide: MCP connector or client-side MCP helpers

The Model Context Protocol (MCP) lets a server expose tools, prompts and resources. The Claude API offers two ways to work with such a server, and the choice depends on where the server runs and what you need from it.

**Choose the `mcp_servers` API parameter** when the server is remote, reachable by URL, and tools are all you need. This is the MCP connector, a beta feature of the Messages API (beta header `mcp-client-2026-11-21`) available on the Claude API, Claude Platform on AWS, Claude Models on Google Cloud (Anthropic managed) and Microsoft Foundry. You write no MCP client. Each server entry is paired with an `mcp_toolset` in `tools`. If the server requires OAuth, put the access token in the entry's `authorization_token` field:

```json
{
  "mcp_servers": [
    {
      "type": "url",
      "url": "https://example-server.modelcontextprotocol.io/sse",
      "name": "authenticated-server",
      "authorization_token": "YOUR_ACCESS_TOKEN_HERE"
    }
  ]
}
```

**Choose the Anthropic SDK's client-side MCP helpers** when any of these applies:

- The server is local, such as a stdio server.
- You need MCP prompts.
- You need MCP resources.
- You want more control over the connection.

On this path your application manages the MCP client connection itself, using an MCP SDK for your language next to the Anthropic SDK. The helpers are functions that translate MCP types into Claude API types, which removes the conversion code you would otherwise write by hand.

**Check your language before deciding.** Helpers exist for Python, TypeScript, C#, Go, Java, PHP and Ruby. The Anthropic Rust SDK has none, so a Rust application that wants a remote server's tools sets `mcp_servers`.